**My understanding was that a Managed Agents session defines its own model and prompt, so I can skip making an agent. True in Go?**

No. A session in Claude Managed Agents refers to an agent that already exists, so `client.Beta.Agents.New(ctx, anthropic.BetaAgentNewParams{...})` must run before `client.Beta.Sessions.New`. The agent is the object that carries the name, model, system prompt and tools. It is reusable and versioned: create it once, store `agent.ID`, and pass that ID to later sessions instead of creating a fresh agent in the request path. You may be thinking of the `agent_with_overrides` form of `agent`, which lets a session override the model, system prompt or tools for that session only. That form still builds on an existing agent.